The Zoom Cobrowse SDK token server accepts a POST to its base URL. The JSON body holds `role` (1 for customer, 2 for agent), `userId` and `userName`, and the response is a JSON object whose `token` field contains the JSON Web Token. The Zoom plugin's get-started guide illustrates the exchange:

```javascript
// POST https://YOUR_TOKEN_SERVICE_BASE_URL
{
  "role": 1,           // 1 = customer, 2 = agent
  "userId": "user123",
  "userName": "John Doe"
}

// Response
{
  "token": "eyJhbGciOiJIUzI1NiIs..."
}
```